# Troubleshooting: the Claude icon is missing in VS Code

**Symptom.** The Claude Code VS Code extension shows no Claude icon, either at the top right of the editor or in the Activity Bar on the left.

**Check 1: Is a file open?** The editor's icon appears while a file is open. With no file in view, open one and look at the top right again.

**Check 2: Is the folder trusted?** The extension doesn't work in Restricted Mode, which is part of VS Code's workspace trust feature. If you trust the folder, run **Workspaces: Manage Workspace Trust** from the Command Palette. The condition matters: take this step only for a folder you trust.

**Check 3: Is VS Code recent enough?** Open VS Code's **About** dialog and read the version. It should be 1.94.0 or later.

**Check 4: Is another extension in the way?** Temporarily turn off your other AI extensions to check for a conflict, then look for the Claude icon again.

**Another way in.** The icon isn't the only entry point to the chat panel, the place where you hold a conversation with Claude. You can also open the chat panel from the Status Bar or from the Command Palette, which opens with `Cmd+Shift+P` on a Mac and `Ctrl+Shift+P` on Windows or Linux.